Getting the imports right for OpenTelemetry tracing of Anthropic PHP SDK calls comes down to sorting six classes into two groups. The builder entry point, the tracer provider, the simple span processor and the console exporter factory form one group, and all four are found beneath `OpenTelemetry\SDK`. The trace context propagator and the accessor for the global tracer provider form the other, found beneath `OpenTelemetry\API`.

```php
// Builder, provider, processor, exporter factory
use OpenTelemetry\SDK\Sdk;
use OpenTelemetry\SDK\Trace\TracerProvider;
use OpenTelemetry\SDK\Trace\SpanProcessor\SimpleSpanProcessor;
use OpenTelemetry\SDK\Trace\SpanExporter\ConsoleSpanExporterFactory;

// Propagator, global accessor
use OpenTelemetry\API\Trace\Propagation\TraceContextPropagator;
use OpenTelemetry\API\Globals;
```